Claude Security, Anthropic's hosted codebase scanning service, was available to Claude Enterprise organizations in public beta according to Anthropic's AI-native SDLC playbook of August 21, 2026. The playbook lists five requirements: the Anthropic GitHub App installed on the target repositories (cloud-hosted github.com), Claude Code on the Web enabled, Extra Usage turned on with a spend limit set, premium seats for the people who run scans, and the feature switched on by an admin at claude.ai/admin-settings/claude-code.